**Q: I assume that if I set `betas` on the `anthropic_beta_environment` data source, it overrides whatever beta header values the provider would normally send, so I'd have to list the Managed Agents one myself. Is that right?**

It isn't. In the Anthropic Terraform provider, the optional `betas` argument on `anthropic_beta_environment` is additive. It is a List of String whose values are sent in the `anthropic-beta` header in addition to two other sources of values. The first is `managed-agents-2026-04-01`, which is always sent, so you don't need to list it. The second is the provider's own `betas` setting. Use the data source's `betas` only for extra values beyond those.

```hcl
data "anthropic_beta_environment" "example" {
  environment_id = var.environment_id
  betas          = var.extra_betas
}
```